Each Claude Code terminal session opens in a starting permission mode, and an organization may prefer a different one from the built-in choice. An administrator makes that selection for developers through managed settings, which take precedence over local configuration, using the key `permissions.defaultMode`. When the aim is instead to take auto mode away from developers, the managed setting for that is `permissions.disableAutoMode`.